**Q: Just confirming: once the new Zoom user is active, I post to a meetings endpoint under that user's ID and get the join link back?**

That's correct. The last step of the user-and-meeting creation flow in the Zoom plugin for Claude (anthropics/knowledge-work-plugins, `partner-built/zoom-plugin`) creates the meeting with this call:

```
POST /users/{userId}/meetings
```

Here `{userId}` identifies the user created earlier in the flow. The plugin's guide lists three returned values: `meeting_id`, `join_url` and `start_url`. So the response contains the join link you asked about, along with the meeting's ID and a start URL. This is step 3 of the flow. It uses the `zoom-rest-api` skill and follows step 1, creating the user, and step 2, waiting for activation.